**Q: I came across something called Nutshell CRM in the Claude marketplace. What does it actually do?**

Nutshell CRM is a Claude marketplace listing that links Claude to your own Nutshell account. CRM stands for customer relationship management, the kind of system where a sales team keeps its records of prospects and customers. Once the connection is in place, the listing says you can search your leads, contacts and companies, pull sales reports, and review deal timelines. All of that happens inside the Claude chat, so you don't have to switch to another application to get the information. The listing page offers an "Add to Claude" button.